Adaptive thinking, Claude's way of determining whether and how long to reason, starts over with each request on Claude Platform. This matters in a tool loop, where an application sends tool results back to Claude over several requests. Claude can think ahead of the first tool call, think after any of the results, or never think during the loop. Application code therefore has to work correctly whether or not a given response contains thinking blocks.